**When a pinned AWS rule admits more than one Slack channel**

A trust rule that names a single Claude Tag subject can still accept tokens from several sessions. This happens with a public Slack channel that has been shared inside your Enterprise Grid: sessions elsewhere, such as those in other public channels shared in the same manner, are able to sign in to AWS as that channel's agent. The rule lets all of them through because they present the same value, the shared channel's agent ID.